**How do I get rid of old chats in Claude for Teachers? Also, what happens to everything if my district stops using Claude?**

You can delete your own chats whenever you like from your dashboard, since you control your conversations in Claude for Teachers.

Should your district leave Claude, Anthropic returns the district's data if the district requests it. Anthropic deletes its own copies within 30 days. The exception is data that the law requires to be retained, which falls outside that deletion.